A contractor named Tomasz is writing a storage integration and has three different needs in one afternoon. He wants to find the right article on a topic, read one tutorial from start to finish, and see working examples written only in C#.

The Microsoft Docs plugin for Claude provides three core tools, one for each of these jobs. The first is semantic search, meaning search by meaning, across Microsoft's documentation library. The second is full-page fetching, which retrieves a whole documentation page and converts it to markdown. The third is a dedicated code sample search with language filtering, which narrows examples to a chosen programming language.

For the last need, Tomasz can type "Show me code samples for the Azure Blob Storage SDK in C#". For the tutorial, he asks Claude to fetch the full documentation page.